Lucía, a solo developer with a long train commute, wants to work on code from her phone and have tasks run on a schedule in the cloud. So far she has only used an Anthropic API key.

What she wants is Claude Code on mobile, cloud sessions, and cloud scheduled tasks (`/schedule`). All three require signing in with a claude.ai account, and none is reachable with an Anthropic Console API key or from a third-party provider such as Amazon Bedrock. The same rule covers Ultrareview, Remote Control, MCP events, the Chrome extension, computer use, voice dictation, the `/access` command, the `/eval-builder` command, and Artifacts, which is offered on the Pro, Max, Ultra, Team, and Enterprise plans. Lucía's step is to sign in to Claude Code with a claude.ai subscription account, then check per-plan availability for the features she intends to use.